Whether an output carries the header "ATTORNEY WORK PRODUCT" or is framed as research depends on who said they would be using the tool. Lawyers receive that header. Non-lawyers receive the research framing, and they also meet attorney-review checkpoints ahead of any regulator-facing step. This applies across all skills of the regulatory-legal plugin in anthropics/claude-for-legal, and the deciding input is the role selected during setup with the cold-start-interview skill.